A band-name generator is being moved to the Claude API, and its old configuration file sets the randomness value to 1.3 for wilder suggestions. The client sends API version `2023-06-01`, and the request comes back as HTTP 400.

On version `2023-06-01`, `temperature` must be between 0.0 and 1.0, and an invalid value returns a 400 validation error (`invalid_request_error`). The developer needs to bring 1.3 into that range.

Some models need the parameter deleted instead. Claude Opus 5.6, Claude Sonnet 5.6, Claude Opus 5.5, Claude Opus 5, Fable 5/5.1/5.2 and Opus 4.8 and 4.7 have removed `temperature`, and sending it returns 400. The exception is Claude Sonnet 5.6, which can accept a default value before API version `2026-10-21`. On version `2026-10-21`, any `temperature` returns 400 on every model.